**Does locking permission rules also lock MCP servers in Claude Code?**

*I've set `allowManagedPermissionRulesOnly` to `true` in managed settings. I figured that also pins the MCP server allowlist to ours. Anything else needed?*

Yes, a second key. `allowManagedPermissionRulesOnly` deals with permission rules, meaning the allow, ask and deny rules from user, project, local and `--settings` files and from `--allowedTools`. It leaves the MCP server allowlist unlocked.

To make your organization's managed MCP allowlist the only one Claude Code applies, set `allowManagedMcpServersOnly`, which is also a Managed-scope key. If you want control over both permission rules and the MCP allowlist, deploy both keys in managed settings.